# Design note: where deferred tool definitions go inside the Claude API

The tool search tool, supported on Claude 4.5 and later models, lets Claude find tools marked `defer_loading: true` on demand. This note traces a deferred definition through the API and sets out what an application has to do at each stage.

**Before discovery.** The API leaves deferred tools out of the system-prompt prefix. Their definitions are in the request's `tools` parameter but not yet in Claude's context.

**At discovery.** When a search turns up a deferred tool, the API appends a `tool_reference` block inline in the conversation. That block is a pointer that names the tool. In the response, references arrive inside a `tool_search_tool_result` block:

```json
{
  "type": "tool_search_tool_result",
  "tool_use_id": "srvtoolu_01ABC123",
  "content": {
    "type": "tool_search_tool_search_result",
    "tool_references": [{ "type": "tool_reference", "tool_name": "get_weather" }]
  }
}
```

The `tool_use_id` is the `srvtoolu_...` ID of the search call that produced these results.

**After discovery.** Before Claude sees the conversation, the API swaps each reference for the complete tool definition. This expansion is automatic.

**What the application owns.** Two duties remain on the client side:

- Store the `tool_search_tool_result` block in the message history exactly as received. Do not write code that replaces references with schemas.
- Supply all matching definitions in `tools`. Automatic expansion depends on them being there.

**Interaction with strict mode.** Strict mode relies on a grammar that the API compiles. On Claude 5.5 and earlier models, that grammar is built from the full list of tools. Combining `defer_loading` with strict mode on those models therefore doesn't cause the API to recompile it.